**Q: I'm used to picking a model for each job. Where's the model picker in Claude Duet? I'd also like to jump into its browser when it's on a tricky site.**

Neither is possible during the research preview. Claude Duet gives you no model choice: it runs on Claude Opus 5.5, and it judges for itself how much effort each job calls for. The browser is the cloud browser that Claude Duet uses for websites without a connector. For now you can't view that browser while Claude Duet works in it, and you can't take control of it partway through.